An address of the form `<your-account>.dragonboat.io/mcp` is an account-specific access point, with `<your-account>` replaced by the name of the account in use. Using it depends on one condition: the person must hold a Dragonboat account on which MCP, the Model Context Protocol, has been enabled. This address and this requirement belong to Dragonboat, a plugin in the Claude marketplace.